Fatima's team runs on AWS credentials, and she needs to follow one thread of an agent session live. The command that a colleague shared points at `api.anthropic.com` with a Bearer API key, which does not match her setup.

On Claude Platform on AWS, the beta Managed Agents endpoint Stream Session Thread Events has a regional host and authenticates with AWS SigV4 signing:

```bash
curl https://aws-external-anthropic.$AWS_REGION.api.aws/v1/sessions/$SESSION_ID/threads/$THREAD_ID/stream \
    -H 'anthropic-version: 2026-10-21' \
    -H 'anthropic-beta: managed-agents-2026-04-01' \
    --aws-sigv4 "aws:amz:$AWS_REGION:aws-external-anthropic" \
    --user "$AWS_ACCESS_KEY_ID:$AWS_SECRET_ACCESS_KEY" \
    -H "x-amz-security-token: $AWS_SESSION_TOKEN" \
    -H "anthropic-workspace-id: $ANTHROPIC_AWS_WORKSPACE_ID"
```

The region appears in both the hostname and the `--aws-sigv4` string, whose service name is `aws-external-anthropic`. Her access key ID and secret go in `--user`, the session token goes in `x-amz-security-token`, and the workspace ID goes in the `anthropic-workspace-id` header. The path after the host is the same as on the Claude API.